**Dynamic workflows and usage limits in Claude Code**

Dynamic workflows in Claude Code were improved in version 2.1.271 (September 14, 2026) to cope with usage limits. When the user hit their usage limit, the workflow paused, and it continued automatically once the limit reset. Previously, the agents affected by the limit were dropped from the workflow.